**One subagent is off track. How do I halt it and leave the others working?**

*Claude Managed Agents, multiagent session, TypeScript SDK. I believed a plain interrupt like this targets just the primary thread, so how would I aim at a different one?*

```ts
await client.beta.sessions.events.send(sessionId, {
  events: [{ type: 'user.interrupt' }],
});
```

That plain interrupt is much wider than you think. Without `session_thread_id`, a `user.interrupt` in a multiagent session interrupts the primary thread and every other non-archived thread. It is not primary-only. To stop only the wayward subagent, pass `session_thread_id` identifying its thread, and that thread alone is stopped. One exception applies: while the session is paused at its budget with all threads at the cap, an interrupt is accepted and ignored.